**Looking for a record of Claude Duet chats**

An admin who wants a record of what members discussed in Claude Duet, including in Claude Duet for Mac, might turn to two places, and neither is suitable. Cowork monitoring shouldn't be relied on for these chats. The other place is the Compliance API, and Claude Duet chats aren't in it yet, nor are their screenshots or the text that came from files. Organizations can use the Mac app on a Team plan, or on an Enterprise plan through the private beta.